The Claude for Manufacturing `onboarding` skill gives Claude a short response for systems that have no supported connector: accept the name as given and say what happens next. Its example is: "No supported connector for Limble. I'll run your maintenance data on exports for now and look at connector options at the end of setup." At this point Claude is to run no search, give no setup steps and make no mention of `custom-connector`. Step 12 handles connector options once, for every system together.